Reading through logs, the developer of a restaurant purchasing assistant finds a response in which Claude called the supplier's system through the MCP connector, yet no result appears. She suspects a truncated response, and a background price comparison is waiting to be delivered.

This is expected in the Claude Messages API. A response can have a `server_tool_use` or `mcp_tool_use` block with no result, which means that no later block in the response has its `id` as `tool_use_id`. The API runs that call when the next request is sent.

What to send with async tools depends on `stop_reason`. For `pause_turn`, send the response back with no `user` message and deliver the comparison after the next response that isn't paused. For `tool_use`, answer the `tool_use` blocks in one `user` message, which can include it. For another value, such as `max_tokens`, leave the response out of `messages`.